**The claude.ai skills setting and Claude Tag Bundle plugins**

The skills setting in claude.ai affects which plugins the Claude Tag API can add to a Bundle. When your organization has turned skills off, a request that adds a plugin returns `400` with `plugin_not_available`. Plugins that Anthropic publishes for Claude Tag are exempt from this condition, though the other conditions for adding still apply to them. The Claude Tag API is in beta and is available to Claude Enterprise organizations only.